Priya leads a small platform team whose command-line tools are written in Python, and management wants them in TypeScript. She has never moved a large codebase between languages and wants to know what order the work should follow.

Anthropic's GitHub repository anthropics/code-migration-kit-with-claude-code includes a skill for Claude Code, defined in `skill/SKILL.md` and named `code-migration`, that runs a large-scale language migration in six steps:

1. Create the map and the rules.
2. Stress-test the rules.
3. Translate everything.
4. Compile.
5. Run it.
6. Match behavior.

The kit defaults to structure-preserving migrations, meaning the same architecture and data structures in a new language, because that is the case where the process is mechanical enough to template. The repository is reference code, a companion to a blog post, and is not actively maintained.